**New contributor here. Do I construct an `Anthropic` client at the top of every test in anthropic-sdk-python, or is there something shared?**

There are shared pytest fixtures, and the repository's CLAUDE.md contributor guide asks you to use them. They are named `client` and `async_client`, and both live in `tests/conftest.py`. They point at `TEST_API_BASE_URL`, and they accept a strict-validation parameter.

The guide allows one exception: build your own client only when the test needs specific client arguments. If your test doesn't depend on how the client is configured, take `client` or `async_client` from `tests/conftest.py` and skip the manual construction. The same guide asks tests in the Anthropic SDK for Python to cover both the sync and async clients.